Matching Claude Code activity to the staff directory works for most rows at a marine navigation software shop, but a few have no email address to join on.

The Claude Code Analytics API describes who did the work in the `actor` field, which takes two forms. A user appears as a `user_actor` with an email address:

```json
"actor": {
  "type": "user_actor",
  "email_address": "developer@example.com"
}
```

Activity performed with an API key appears as an `api_actor`, which carries `api_key_name` instead. Users who authenticate through OAuth show up as `user_actor`, the most common case.

The join should check the actor's `type` first. For `user_actor`, look up `email_address` in the directory. For `api_actor`, use `api_key_name` as the label, perhaps mapped to an owner in the shop's own table. Fetching these records from `/v1/organizations/usage_report/claude_code` requires Admin API credentials.